An engineering manager has a list of tedious manual chores that nobody has time to automate, plus a folder of reports that nobody has time to read closely. GitLab applied Claude to both kinds of work, as Anthropic's Claude Enterprise case study on GitLab describes.

For internal tool development, GitLab developers used Claude to create small applications and scripts, which introduced new automation into their workflows. For data analysis, GitLab teams uploaded reports and then used Claude to ask questions and gain insights from the data. The first use belonged to developers specifically, while the case study attributes the second to teams in general. Both appear in its list of workflows that Claude for Work supported across GitLab.